A learner who has finished "Next Steps" in "AI Capabilities and Limitations" on Claude Academy has one item remaining ahead of the completion badge. That item is listed at 8 minutes, and no other quiz appears anywhere in the course, including the four topic sections. It is named the Course Quiz.